A developer who is building the path from a shopping or merchant agent's output to a frontend, or reviewing one, needs to know how the server enriches components, how suggestion chips work, what the event stream carries, how cards render progressively, which components each role has built in, and how to add one for a vertical. In the commerce-builder plugin for Claude Code (repository anthropics/commerce-agents), the skill meant to load for that work, and which sets out the reference presentation-tool contract, is commerce-ui-tools.